An application that sends Claude both quick lookups and demanding problems needs fast replies for the first kind and real reasoning for the second. An agent has the same need inside a single task, since some steps are easy and others are not. Claude Platform covers both cases by letting Claude choose, request by request, whether thinking happens and how much of it there is, with no token budget set by the developer. This behavior is called adaptive thinking.